On her first day with Claude Code, a platform architect plans to pour the whole team wiki into the file that gives the assistant project context. That file is CLAUDE.md, and Anthropic's guide to it, dated November 25, 2025, advises against her plan: "It's tempting to create a comprehensive CLAUDE.md right away. Resist that urge." The reason is that CLAUDE.md is added to Claude Code's context every time, so from a context engineering and prompt engineering standpoint the guide recommends keeping it concise. For material that still needs a home, the guide offers one option: break the information into separate markdown files and reference them inside CLAUDE.md. The architect could therefore keep the main file short and move longer topics into their own files that CLAUDE.md points to.